**`ids[]` leaves unknown IDs out of `data`**

With `ids[]`, the Claude Files API list endpoint looks up the file IDs it is given and returns the matches in the response's `data` field. An ID that resolves to no file in the caller's workspace is dropped from `data`, and the API reports no error for it. A successful response therefore doesn't prove that every file exists. Finding the gaps takes a comparison of the requested IDs against the returned ones, for example in Python:

```python
missing = set(requested_ids) - set(returned_ids)
```